Test cases for a Claude-powered bird-identification app pair a short note with a photo, and the developer's first review document is one long paste that the app's owner cannot navigate.

The default review format in the `/claude-api build-eval` workflow is a markdown file in two parts. An overview table lists `id`, `tags`, `expected` and the path of any attached file. One section per case follows, holding the input text in a fenced block:

````markdown
| id | tags | expected | attached file |
|---|---|---|---|
| bird-01 | coastal | oystercatcher | photos/01.jpg |

## bird-01

```
Black and white, long orange bill, seen on the mudflats.
```
````

Each fence must be longer than any run of backticks in that case's text. The owner reads these inputs to approve the eval, the graded test of the app, before work continues.